**Web adapter versus webhook adapters in the Chat SDK × Managed Agents quickstart**

The research analyst in `managed-agents/chat-sdk` (anthropics/claude-quickstarts) runs on the web adapter of Vercel's Chat SDK, backed by Claude Managed Agents sessions. Moving it to a webhook surface such as Slack or WhatsApp reverses several of its choices.

| Question | Web adapter | Webhook surface |
|---|---|---|
| How does the reply travel? | On the response to the `/api/chat` POST, held open until the handler returns | Through the platform's API, posted later |
| What does the handler do? | `src/bot.ts` awaits the whole turn | Acknowledges the platform webhook within seconds |
| Who creates the session? | The browser page | The handler, once per new platform thread |
| How is the session found? | The `conversationId` in `web:{userId}:{conversationId}` is the session ID, verbatim | A stored mapping in thread metadata or a small table |
| How does the tool-call trace look? | A collapsed, expandable plain-text list | The raw fence, unless filtered or re-rendered |

On web, two streams stay open together: the adapter's response to the browser and an Anthropic SSE stream for the same turn. Each `agent.message` is forwarded with `thread.post()` and written as its own text part, so the acknowledgment appears in seconds and the brief follows minutes later on that same response. The web version uses no webhook from Anthropic or from a platform, and no `ANTHROPIC_WEBHOOK_SIGNING_KEY`. Firing and forgetting would break it, since an early return closes the only channel the reply can use.

The last table row needs work before shipping elsewhere. The trace records each tool call's name and input hint, marks failures, and is posted as ordinary text inside a fence labeled `tools` when a turn ends cleanly. A non-web adapter displays that fence literally, so it has to be filtered out or re-rendered per surface.